**Q: I've run the default board prep task in the agent-sdk-workshop Chief of Staff breakout plenty of times now. What else should I throw at it?**

The Chief of Staff breakout in Anthropic's agent-sdk-workshop suggests four more test prompts, which you type in place of pressing Enter for the default task:

```text
Prep me for the Ironvane Freight Systems call on Thursday.
Draft a follow-up email to Morgan Lee after the Ironvane call assuming it went well.
What's the hardest board question I'll get tomorrow and what's my answer?
I prefer one-line bullets, not full sentences. Remember that.
```

The last one has an extra step. It states a preference, and you then run the agent again afterward.